**My teammate says the fingerprint command is the ground truth for which CA our MCP tunnel proxy uses. Our last CA replacement failed halfway. Should I trust the output? (Claude Enterprise)**

Not by itself. The proxy can use an old certificate authority (CA) that the fingerprint command doesn't print. Add the old fingerprint from your own records to the list of CAs in use when both of these are true:

- A CA replacement failed or isn't finished, or a CA was lost.
- A proxy, including one on an added host, might still serve the old server certificate.

Your failed replacement meets the first condition, so consider whether any proxy might still serve the old certificate. If one might and you have no record of the old fingerprint, revoke nothing and contact your Anthropic account team. On research preview tunnels, this applies from release 3.0.0.